**Which part of my prompt to Claude deserves the most effort? I usually pile up background first and get to the actual request near the end.**

Put your best effort into the opening line. The Claude Academy course "Claude with Amazon Bedrock" teaches that the first line of a prompt is the most important part of the entire request, because it sets the stage for everything that follows. Getting it right can dramatically improve your results.

If your task is buried at the end of the prompt, move it to the top as a plain statement. An opener such as "Write three paragraphs about how solar panels work." establishes the job before Claude reads anything else.